**I'm sizing a database column for the `signature` on Claude thinking blocks. Is the length fixed, and does it shrink with `display: "omitted"`?**

Don't design around a length. The signature is opaque, so code shouldn't depend on how long it is or try to parse it. Store the value exactly as received.

The `display` setting, which controls the thinking text that you see, has no effect here: the signature is the same for every `display` value. It holds Claude's full thinking in encrypted form. When the block comes back on a later request, the Claude API uses the signature for two jobs: to verify that Claude wrote the block, and to restore the earlier reasoning.